A small studio is pricing a subscription for a game-master bot built on Claude Fable 5.2. Every turn resends a large rulebook, and the founder's first estimate charges that rulebook at the full input rate each time, which makes the product look unaffordable.

Prompt caching, which stores a repeated prefix so that later requests read it cheaply, changes the estimate. Claude Fable 5.2 lists these prices per million tokens: $8 for input, $10 for a 5-minute cache write, $16 for a 1-hour cache write, $0.20 for a cache read, and $40 for output.

For a 100,000-token rulebook, that works out to $0.80 as plain input, $1.00 or $1.60 to write depending on the duration, and $0.02 per read while the cache lasts. These rates apply to Claude Fable 5.2; another model's read price has to be looked up separately.